**Selecting, installing and favoriting plugins from the keyboard**

To keep a plugin near the top of the Installed tab in Claude Code's plugin dialog, select it and press F, which runs `plugin:favorite`. Space switches a plugin's selection on or off through `plugin:toggle`, and I installs whatever is selected through `plugin:install`. Those three keys are defaults of the `Plugin` context, and a block like this in your keybindings file binds `o` to installing:

```json
{
  "bindings": [
    { "context": "Plugin", "bindings": { "o": "plugin:install" } }
  ]
}
```